The session event stream in Claude Managed Agents (beta) is opened as a context manager in the Python SDK. Inside the `with` block, the client sends its `user.message` event, then iterates over the stream and branches on `event.type`:

```python
with client.beta.sessions.events.stream(session_id) as stream:
    client.beta.sessions.events.send(
        session_id,
        events=[{"type": "user.message", "content": [{"type": "text", "text": "Deploy main to staging."}]}],
    )
    for event in stream:
        match event.type:
            case "session.status_terminated":
                break
```

The order is fixed by this layout: the stream is already open when the message goes out. A full client adds a `case` for each other event type that it handles.